**Which hooks ship with /call Me, and when does each fire?**

Four hooks come with /call Me, the Claude marketplace plugin that lets Claude call or text your phone. A hook runs automatically when a particular event occurs, and each of these is named for its event.

Two of them mark the edges of a session: SessionStart runs when a session starts, and SessionEnd runs when a session ends. The other two are tied to the conversation itself. UserPromptSubmit runs when a prompt is submitted, and Stop runs when Claude finishes responding. Note the difference between Stop and SessionEnd, since the names can be confused: Stop follows the end of a response, while SessionEnd follows the end of the session.